**Expectedness of Adverse Events in the FDA Clinical Protocol Template**

Anthropic's anthropics/healthcare GitHub repository includes a clinical-trial-protocol skill, and one of its assets is FDA-Clinical-Protocol-Template.md, a template for Phase 2 and 3 trial protocols run under an Investigational New Drug (IND) or Investigational Device Exemption (IDE) application. Section 8.3.3.3 of the template, titled Expectedness, explains how a protocol should separate expected adverse events (AEs) from unexpected ones.

Expected adverse reactions are AEs known to occur for the study intervention, meaning the drug, biologic or device under study. The template says they should be gathered in a standard, systematic format, graded on a scale based on functional assessment or on the magnitude of the reaction.

Expectedness is judged against a named body of evidence. Protocol writers must identify the reference safety information they will use, for example the Investigator's Brochure (IB) or approved labeling. The judgment rests on awareness of AEs previously observed, and not on what might be anticipated from the intervention's properties.

An AE or suspected adverse reaction counts as "unexpected" when the IB, package insert or device labeling does not list it, or does not list it at the specificity or severity that has been observed. Where an IB is not required or available, the test is whether the event is inconsistent with the risk information described in the protocol, as amended.

The template offers example wording, to be customized as needed: "<Insert role> will be responsible for determining whether an adverse event (AE) is expected or unexpected." That example treats an AE as unexpected if its nature, severity or frequency is not consistent with the risk information previously described for the study intervention.